**Where a plugin's hooks live and how they combine with a user's**

Hooks shipped by a Claude Code plugin merge with those the user already has, and they run in parallel, according to Anthropic's hook-development skill. To declare them, the author names an event (PreToolUse, Stop and SessionStart are examples) and gives it entries pairing a `matcher` with a `hooks` array:

```json
{
  "hooks": {
    "PreToolUse": [
      {
        "matcher": "Write|Edit",
        "hooks": [
          {
            "type": "prompt",
            "prompt": "Validate file write safety"
          }
        ]
      }
    ]
  }
}
```

The outer `hooks` wrapper is required for plugins, and the file that holds it all is `hooks/hooks.json`.